A junior accountant is looking at a long list of token comparisons and only wants to see the ones that are badly off. She opened the PDF copy and cannot find any way to narrow it down.

She needs the other file. The tres-asset-balance-validation skill in the TRES Finance plugin for Claude Code, which checks TRES wallet balances against DeBank, produces its report in HTML and PDF, and the filter bar appears only in the HTML version. Its buttons filter rows by status: All, Match, Minor, Major, Missing, Untracked and Position.

In the HTML report she picks Major, the status for assets whose delta between TRES and DeBank is greater than 10%. Choosing All brings every status back into view.